A data engineer gives Claude Code an objective that waits on a background job lasting most of the day. She finds half-hourly check-ins too frequent, and she also wants the objective back when she reopens the session tomorrow.

Both points concern `/goal`, and Claude Code 2.1.239 (August 21, 2026) changed both. Repeat check-ins on long-running background work began to back off: 30 minutes, then 1 hour, then every 2 hours, instead of repeating every 30 minutes. The release also made a session resumed from the picker restore its active goal:

```
claude --resume
```

She picks the session from the list and the goal returns with it. A later release, 2.1.246 (August 25, 2026), limited idle sessions to starting three such check-ins per goal, with her next message allowing three more.